# CA certificates for MCP tunnels in the Claude Admin API

An MCP tunnel can have a certificate authority (CA) certificate registered against it. That certificate has one job. When Anthropic terminates the inner TLS session, it verifies the gateway's server certificate against the registered CA. Only the public CA certificate is uploaded.

The Admin API operation for this is Create Tunnel Certificate:

```
POST /v1/organizations/tunnels/{tunnel_id}/certificates
```

This endpoint is in beta, and it is also deprecated. It has been superseded by `/v1/tunnels` on the Claude API and will be removed after a migration window, so it matters mainly to integrations that already depend on it.

A call supplies two inputs. The first is the `tunnel_id` path parameter, a string that holds the ID of the Tunnel, such as `tnl_01Hx9Kp2RtQvMn3sWbYdLcF8`. It determines which tunnel receives the certificate. The second is the body parameter `ca_certificate_pem`, a string that carries the CA certificate as PEM-encoded X.509.

Three rules govern the PEM string:

- It contains exactly one certificate, so a file with several certificates concatenated does not qualify.
- It contains no private-key material.
- Its maximum length is 8192.

A separate limit applies to the tunnel itself, which holds at most two non-archived certificates. The limit is stated in terms of certificates that have not been archived, and each registration request still carries a single certificate. An organization that wants two CA certificates on one tunnel therefore sends two requests with the same `tunnel_id`.